# How to Render a Word Document as Images with the Example DOCX Skill

A skill is a set of custom instructions, written in a SKILL.md file, that extends Claude's capabilities for a particular task or domain. Anthropic's article "How to create Skills: Key steps, limitations, and examples" (November 19, 2025) reproduces a DOCX skill that tells Claude to turn a Word file into images when it needs to analyze the document visually. These steps follow that skill.

**Step 1. Install whatever is missing.** The skill lists five required dependencies, to be installed if they are not already available:

```bash
sudo apt-get install pandoc
npm install -g docx
sudo apt-get install libreoffice
sudo apt-get install poppler-utils
pip install defusedxml
```

Two of them do the image work: LibreOffice handles PDF conversion, and Poppler supplies `pdftoppm`, which converts PDFs to images. The other three serve different jobs. Text extraction falls to pandoc, new documents are created with docx, and defusedxml provides secure XML parsing.

**Step 2. Convert the DOCX file to PDF.**

```bash
soffice --headless --convert-to pdf document.docx
```

**Step 3. Convert the PDF pages to JPEG images.**

```bash
pdftoppm -jpeg -r 150 document.pdf page
```

The result is a set of files with names like `page-1.jpg` and `page-2.jpg`.

**Step 4. Adjust the options if the defaults in the command do not fit.** The `-r 150` option sets the resolution to 150 DPI, and the number can be changed to balance image quality against file size. JPEG output comes from `-jpeg`, which can be replaced with `-png` if PNG is preferred. The last argument, `page`, is the prefix given to the output file names.